While tidying the configuration of a hosted shopping assistant, a staff engineer at a toy company spots a single built-in platform tool switched on. She wonders whether it is a leftover she can remove.

It is there on purpose. In Anthropic's commerce-agents repository, the shopping agent's Managed Agents manifest, `agent.yaml`, enables only `read` among the built-in agent tools. The reason is that the platform loads skill bodies with it, and the manifest declares 5 skills. She should leave `read` enabled.

The agent's other tools come from elsewhere. Its 13 storefront tools are served by the `storefront` MCP server that the business hosts, and its 7 presentation tools are custom tools that the host app executes. No other built-in Managed Agents tool is turned on.